**Enterprise Admin API keys compared with Console Admin API keys**

Enterprise Admin API keys are created in claude.ai and belong to Claude Enterprise organizations. Such an organization sends this key when it calls the Admin API, the programmatic interface for organization administration, and uses it in place of the Console Admin API key (`sk-ant-admin...`) that Claude Console organizations provision. Some Admin API resources apply only to Claude Console organizations, while the members, invites, and organization info endpoints also apply to Claude Enterprise.